**Q: I keep seeing Legora mentioned alongside Claude. What is it, in that context?**

Legora is a plugin listed on the Claude marketplace, and its purpose is to bring Legora's legal intelligence into Claude. The listing sums it up in one line: "Ask legal questions and get grounded answers with citations." In practice, that means a person working in Claude can raise a legal question and have the answer come from Legora, with citations attached. The marketplace page for the plugin carries an "Add to Claude" link. According to the listing, the plugin works through a Legora MCP server, which handles the legal questions and the research behind them.